A teammate hands over last quarter's recorded sessions from a code-review bot, made on an older model, to test the move to Claude Mythos 5.2. The recordings are full of reasoning, and the replay comes back clean.

The result is empty if that older model lacks preserved thinking. On Claude Mythos 5.2, each `thinking` block's `signature` records the `system` prompt, `tools` and earlier messages, and the Claude API verifies that record when the block is replayed. A block minted by a model without preserved thinking carries no conversation record, so replaying it can never show a prefix break, whatever the bot does to its history.

The test conversations must be captured on the target model. The replay script `drop_block_probe.py` prints the capture's model ids; the developer checks them and, if they are wrong, records new sessions on Claude Mythos 5.2.